**Drawing a diagram of Claude Tag config for my team. Is it just channel and workspace, or is there something above that?**

Add a third box on top. Claude Tag settings for Slack live at three levels. The nearest is the channel, the next is the workspace that contains it, and the broadest is your organization's Slack defaults. Claude Tag's documentation has its own word for each level, a Claude Tag scope, so that is a good label for the boxes.

Leave room for one exception: a code channel, or a channel shared across an Enterprise Grid, can have one more level than those three. The same hierarchy governs inheritance in the Claude Tag API, a beta offered to Claude Enterprise organizations only.